For each of forty sample invoices, a bookkeeping tool's benchmark loop tries one reasoning depth, then a second, then a third, before moving to the next invoice. The resulting cost columns swing in ways the developer can't explain.

Her loop is nested the wrong way for a Claude API effort sweep, which compares values of `output_config.effort`. She should finish all forty requests at one setting before starting the next setting, and send them in the same stable order each time. That keeps cache reads (input served from the prompt cache) comparable from one setting to another. Afterward she checks the cache meters. If they still differ materially between settings, she says so in her write-up and weights the comparison toward output-side cost instead of trusting the totals.